**Custom claim logic in an Anthropic federation rule**

Some checks on a JWT go beyond what the structural matcher fields of an Anthropic federation rule can express. For those, the rule accepts an expression written in CEL, under three limits: `claims` is the only variable it may reference, its result must be a boolean, and it cannot be constant-true. An expression such as `true` draws a 400 error. The field carrying this expression is `match.condition`, part of the rule that Terraform reads with `anthropic_federation_rule`.